**`ant auth status` and Bedrock precedence**

`ant auth status` shows which credentials `ant`, the official Claude Platform CLI, is using. It helps with Amazon Bedrock because several other settings outrank Bedrock settings: `ANTHROPIC_API_KEY`, an auth token, a profile named with `--profile`, Google Cloud settings, Claude Platform on AWS settings and Microsoft Foundry settings all take precedence over a Bedrock region.

```sh
ant auth status
```